**Q: What comes back when I create a Claude Managed Agents session? I'm writing the parser now.**

A successful call to the beta endpoint `POST /v1/sessions` returns HTTP 200 with a session object. You can recognize it by `"type": "session"` and an `id` that starts with `sesn_`. An excerpt:

```json
{
  "id": "sesn_011CZkZAtmR3yMPDzynEDxu7",
  "environment_id": "env_011CZkZ9X2dpNyB7HsEFoRfW",
  "status": "idle",
  "title": "Order #1234 inquiry",
  "type": "session"
}
```

The full object also includes `agent`, `resources`, `outcome_evaluations`, `budget`, `async_tools`, `metadata`, `stats`, `usage`, `vault_ids` and `deployment_id`. The `status` value `"idle"` means that the agent is waiting for input, and sessions start in that state. The other statuses are `"running"`, `"rescheduling"` and `"terminated"`. Expect `budget` to be null when no budget is set.